Building a service that waits for Anthropic to contact it is a different project from writing a client that contacts Anthropic. In a Claude Enterprise organization, the first describes Inference hooks, where Anthropic calls your AI security server (an HTTPS service that returns allow or deny). The second describes the Compliance API, where you call Anthropic's API. Transcript archival shows the contrast: a hook server can archive each transcript as it arrives and always return `allow`, a push-based alternative to polling the Compliance API.